**Omitted settings in `SettingRetrieveResponse`**

`SettingRetrieveResponse`, the Claude Compliance API's effective organization settings object, does not list every setting. When an organization's administrators cannot change a setting, that setting is omitted from the list. Two examples are a setting controlled by Anthropic policy and a setting not available to the organization. There is one exception to this omission rule: settings that report a compliance arrangement with Anthropic.